While writing a typed client for the Claude API, a freelance developer named Tobias reaches the links made for user profiles. He needs to model what the person who clicks such a link will do, and he wants to know which field tells one kind of action from another.

The type he needs is `UserProfileAction`, part of the Claude API's Action URLs for user profiles. An Action URL is a link that sends a profile's end customer to the Verification Portal. `UserProfileAction` describes the action taken by the person who opens that URL, and it is discriminated by `type`, so the `type` field identifies the kind of action. Its definition is:

```
UserProfileAction = UserProfileEnrollEndUserAction
```

Tobias therefore has his client branch on `type`. The definition lists one variant, `UserProfileEnrollEndUserAction`, which carries `type: "enroll_end_user"`.